**`user_profile_id` compared with `connection_id` at revocation**

`user_profile_id` is the wider of the two ID parameters at the Claude Platform OAuth (beta) revocation endpoint, `https://auth.claude.com/v1/oauth/revoke`. It takes a `uprof_` ID, which identifies a user profile (the record that represents a customer in the app's organization), and ends all of the app's connections on that profile in one request. `connection_id` takes an `ocon_` ID and ends only that one connection. A request carries one of these parameters, never both.